**Questions legal teams ask when starting with Claude**

*Which of our systems can Claude connect to?*
Connectors give Claude access to tools a team already uses. Microsoft 365 covers agreements and memos held in SharePoint or OneDrive, and iManage serves teams that file documents by matter. Ironclad holds signed agreements, so Claude can find an NDA already in place with a company. Docusign covers what the team has sent or signed through it. More options, including NetDocuments, appear in the Claude for legal collection.

*Does Anthropic train its models on our content?*
On Team and Enterprise plans, customer content is not used for training Anthropic's models by default, under Anthropic's commercial terms.

*What should we try first?*
Choose something simple to verify. A recently negotiated NDA works well: start a chat in the project that holds your playbook, attach the counterparty's draft, and ask for a review against your positions. Your own redline from that negotiation gives you a benchmark.

*How do we check what comes back?*
Do it before using or sharing the review, in this order. Match each quoted clause to the draft, both wording and section number. Wherever the review reports "no clause found," look through the draft yourself. Then compare the findings with your redline. Report mistakes in the same chat and ask Claude to fix the review.

*What do the colors from /triage-nda mean?*
`/triage-nda` is a skill in Claude's Legal plugin, available in any chat after the plugin is added, that quickly sorts an incoming NDA. GREEN marks it as likely standard, YELLOW calls for counsel review, and RED calls for full legal review.